`permissions` is an object in Claude Code settings that sorts tool use into three groups: tools Claude can use without asking, tools that prompt first, and tools that are blocked. It also sets the default permission mode for new sessions. The object is unset by default. It is valid in all four kinds of settings file: user (`~/.claude/settings.json`), project (`.claude/settings.json`), local (`.claude/settings.local.json`) and managed settings deployed by an organization.